A researcher launched a remote Claude Code session from his office desktop and later asks it to read an artifact. The read is refused with `Artifacts need a claude.ai login`, and the message adds that this remote session authenticates through the machine that launched it. His instinct is to fix the login from inside the remote session.

The fix belongs on the other machine. Claude Code refuses an artifact publish or read when the session has no claude.ai login it can use for artifacts, and this session gets its authentication from the desktop that started it.

So he goes to the office desktop and signs in to claude.ai there. After that he reconnects the remote session. This route applies when the message names the launching machine; other forms of the error call for other steps.